**Reference: Tool Names in the Jetpost Plugin for Claude**

The Claude marketplace on claude.com lists Jetpost as a plugin. The listing presents it as a shared inbox for a user, the user's team and the user's AI, with uses that include passing notes between agents, emailing from chat, collaborating in docs, handing off work, and sharing memory and context. It shows 24 tool names in alphabetical order. Here they are sorted into three groups by the objects that their names mention.

**Notes, comments and activity (eight tools).** Four names refer to a single note: `create_note`, `get_note`, `edit_note` and `append_to_note`. The name `mark_notes` uses the plural, and `add_comment` refers to comments. The group ends with two list tools, `list_activity` and `list_changes`.

**Workspaces, members, invitations and profiles (nine tools).** Five names contain the word workspace: `create_workspace`, `get_workspace`, `invite_to_workspace`, `join_workspace` and `leave_workspace`. Invitations also appear in `get_invite_link` and `cancel_invitations`. The remaining two are `list_members` and `get_profile`.

**Applets, components and a UI spec (seven tools).** Three names refer to applets: `add_applet`, `edit_applet` and `get_applet`. Three refer to components: `add_components`, `get_note_components` and `move_component`. The seventh is `get_ui_spec`.

Some verbs recur across the groups. Seven names begin with `get_`, three with `add_`, three with `list_`, two with `create_` and two with `edit_`.